To archive a federation issuer (an external OIDC identity provider registered with a Claude API organization) from a shell, first get an `org:admin` OAuth access token from `ant auth login --scope org:admin` or a workload identity federation rule; Admin API keys do not work. Store the token in `ANTHROPIC_API_KEY` and send a POST with no body, marked by `Content-Length: 0`:

```bash
curl https://api.anthropic.com/v1/organizations/federation_issuers/$FEDERATION_ISSUER_ID/archive \
    -X POST \
    -H 'Content-Length: 0' \
    -H 'anthropic-version: 2026-10-21' \
    -H "Authorization: Bearer $ANTHROPIC_API_KEY"
```

This command calls the beta Archive Federation Issuer endpoint.